The Claude Tag Custom Gateway sample, in the GitHub repository anthropics/claude-tag-wif-gateway-sample, fails closed everywhere. Five conditions each cause it to reject a request: no token, a bad token, an agent with no mapping to a principal, an unknown service, and a missing downstream credential. When it rejects, the error response is generic and never echoes the contents of the token. Its authorization log, which records each access decision, includes a subject only when that subject came from a token that verified.